Sofia leads a Model Context Protocol (MCP) Working Group with 12 active WG Members, the group's sustained contributors. Three of them ask for a head count on expanding what the group covers, and she needs to know the thresholds.

SEP-2149 (MCP Group Governance and Charter Template, a Final process proposal created 2025-01-15) calls this a formal vote. It is triggered when a WG Member blocks during lazy consensus (the default method, where silence is consent), or when a Lead or three or more WG Members request one. Quorum is 50% of active WG Members. Routine matters pass by simple majority, while scope changes need a 2/3 majority. Every vote is documented with rationale, and Core Maintainer feedback is advisory unless explicitly stated as binding.

The three requests are enough. Sofia needs 6 members for quorum and, since this changes scope, a 2/3 majority.